A freshly added OTLP endpoint to which the Claude API hasn't yet tried to send anything looks different in the Claude Console from one that isn't receiving spans because it was switched off. The first is labeled **No data**. The second is labeled **Disabled**, with the reason available on hover. Along with **Healthy** and **Failing**, these labels appear for each OpenTelemetry destination in the **Delivery** column, which can lag by as much as a minute.